**The `skills/` directory in a Claude Code plugin**

The `skills/` directory is where a Claude Code plugin keeps its skills, each one a `SKILL.md` file placed in its own subdirectory, such as `skills/example-skill/SKILL.md`. According to the README of example-plugin in Anthropic's claude-plugins-official repository, skills are the preferred format for two kinds of extension: capabilities that the model invokes, and slash commands that the user invokes.